**Five misconceptions about CMEK with AWS KMS**

Customer-managed encryption keys (CMEK) let Claude Platform and Claude Enterprise protect data with a key that you create in AWS KMS. Each belief below leads to a mistake during setup. In both products, putting the key to use can't be undone.

**"Each team in Claude Enterprise can have its own key."**
Claude Enterprise accepts exactly one key, and it applies to the entire organization. Attaching a key to an individual workspace is how Claude Platform works.

**"The Claude Console is the only way to add and attach a key."**
On Claude Platform, that part of the setup can be scripted with the Admin API instead.

**"Once the key is added, it covers everything in our Claude Enterprise organization, old and new."**
Protection under the key begins when the key is added and applies to data written after that. The change also reaches users, since some features turn off or change, and you should tell them which ones.

**"No Encryption key setting on my workspace means something is broken."**
A Claude Platform organization with legacy zero data retention (Legacy ZDR) has an extra step. Select the workspace, then choose **Standard data retention**, and **Encryption key** appears. After you click **Save**, the data retention terms need your **Accept**.

**"Claude Platform skips the confirmation that I've read the CMEK documentation."**
Both products require that checkbox. People miss it on Claude Platform because it isn't part of adding the key. It arrives during attachment to a workspace, after **Save** and ahead of **Confirm**. Claude Enterprise places it in the **Add key** dialog, before **Continue**.